A developer building an inventory-reorder agent for a retailer has been given a long-lived key for the company's model proxy and looks for a YAML field to paste it into. A self-hosted Claude Managed Agents server keeps credentials out of its settings file. With `inference.provider: gateway` and the `env` supplier, the required `inference.credentials.env.var` holds the name of the environment variable that contains the key.

```yaml
inference:
  provider: gateway
  credentials:
    supplier: env
    env:
      var: RETAIL_PROXY_KEY
```

`RETAIL_PROXY_KEY` is a name the developer chose; the key itself lives in that variable.

Should the retailer move to Microsoft Entra ID tokens, the supplier becomes `azure`, which requires `inference.credentials.azure.scope` instead. That value is the scope that the server requests tokens for: the application ID URI or the application ID of the gateway's app registration, followed by `/.default`.